**Code in Claude Desktop** is a simple-value setting on the Config page of Claude for Government, meaning that the most specific level that sets it wins. That rule lets an organization owner give it to a single directory group, which is a group the identity provider has pushed over SCIM. First turn the feature off on the organization's Config page. Then, on that same page, choose the group in the scope bar, the control that says whose settings are being edited, and turn the feature on.